Whenever someone at a greenhouse grower asks why a team exists in Claude, the help desk has to guess whether a colleague set it up by hand or the company's login system generated it. A developer starts comparing team names against an export from that system.

No comparison is needed. Each group in a Claude Enterprise (claude.ai) organization records where it came from in `source_type`, which the Admin API returns. The value `scim` marks a group provisioned by the identity provider, and `direct` marks a group created in claude.ai.

The developer lists groups with `GET /v1/organizations/rbac_groups`, using an Enterprise Admin API key that has `read:rbac_groups`, and labels each row:

```python
# group is one parsed JSON group record
labels = {"scim": "From identity provider", "direct": "Created in claude.ai"}
origin = labels[group["source_type"]]
```